Users of a home-renovation advisor complain that it forgets the last few things they said. The cause is in the code: a summary is fetched while the chat continues, and on arrival the whole message list is overwritten with it.

Background compaction on Claude Platform (beta header `compact-2026-09-04`, select models) calls for a narrower swap. When the response to the compaction request has `stop_reason` `"compaction"`, the application removes from the front of the history exactly those messages that the request held. The returned message, which carries the compaction block (the summary), goes in their place. Any turn added after the request was sent remains behind it.

Suppose the request contained messages 1 to 5, and the homeowner and Claude produced messages 6 to 8 while it ran. The correct history after the swap is the compaction block, then 6, 7 and 8.